Required and Installed by default are two ways a Team or Enterprise organization can offer an organization-managed Claude plugin, and they differ in what a member may do. A member who doesn't need a plugin that was installed by default can turn it off. A required plugin can't be turned off or removed. The restriction carries over to Claude Code, where required plugins can't be disabled either.